**I'm fairly new to programming and thinking of contributing to Anthropic's claude-code-action repo. Does its code of conduct protect beginners too, or just the usual categories like race and religion?**

Beginners are covered, since level of experience is named explicitly. In the Code of Conduct of anthropics/claude-code-action, members, contributors and leaders pledge to make participation a harassment-free experience for everyone. The full list of traits that the pledge names is age, body size, visible or invisible disability, ethnicity, sex characteristics, gender identity and expression, level of experience, education, socio-economic status, nationality, personal appearance, race, religion, and sexual identity and orientation. A second pledge commits the same people to act and interact in ways that contribute to an open, welcoming, diverse, inclusive and healthy community.